**`default_installation_preference` and new plugins**

`default_installation_preference` is the field on a marketplace object in the Claude Enterprise Plugins API that carries the default installation setting for the marketplace's plugins. It matters as soon as you create a plugin through the API, because the new plugin holds no installation settings and inherits this default. Where nobody has set one, the plugin resolves to `not_available` and members do not see it until you give it a setting or a default is set.